A resumed Claude Security scan should run the plugin's own script and not the copy held by the Claude Code session. Passing `scriptPath` on the renewed `Workflow` call would run the session's copy, so Claude is instructed to leave it off, including when a notice suggests using it. This prohibition is written into `continue-scan.md`, the Claude Security plugin's recipe for continuing a scan that stopped.